**Worked example: rolling out Claude for PowerPoint with the custom manifest**

Priya administers Microsoft 365 for a consulting firm where the Office Store is disabled. The consultants want Claude for PowerPoint, Anthropic's add-in, because it builds new slides on an existing client or corporate template and can generate a whole deck structure from a natural language description.

She starts with the devices. The Windows laptops have Microsoft 365 subscriptions and must be on build 16.0.13127.20296 or later. The Macs need PowerPoint version 16.46 or later together with macOS 13.3 or later. PowerPoint on the web is supported too.

With the Office Store off, she deploys through the custom manifest, an XML file that she uploads herself:

1. She downloads the manifest from https://pivot.claude.ai/manifest-powerpoint.xml and saves it to a secure location.
2. She signs in at admin.microsoft.com and opens Settings, then Integrated apps.
3. She selects "Upload custom apps", picks "Office Add-in", chooses "I have a manifest file on this device", and uploads the file.
4. The assignment step offers the entire organization, specific users, specific groups, or just herself for admin testing. She picks the consulting group.
5. She reviews the settings and selects "Deploy".

The next morning a consultant reports seeing nothing new. Priya explains that a manifest deployment can take up to 72 hours to show for assigned users and that PowerPoint may need a restart. Two days later the consultant restarts PowerPoint, finds Claude in the Home ribbon, and signs in with his Claude credentials, as users do on first use. He then opens a client template and asks for three new slides.